**A current Claude subscriber tries to use a coupon**

Suppose a user is in the middle of a paid Claude subscription and wants to apply a coupon to the account. Because such offers generally go only to people who are new to paid plans, being an active paid subscriber is a reason for ineligibility. If Claude shows the error "This promotion is not available for your account", the ongoing subscription explains it. Former paid subscribers are ineligible too, so ending the subscription does not turn the user into a first-time customer.